**Q: Our startup wants to build a product on top of Claude. Where do we even start to get API access? Is there something we have to sign up for?**

Start by creating a Claude Console account. That is how an organization that wants to build with the Claude API gets access to it. The Claude Console is the place where your organization creates API keys, adds team members, sets up billing, and tries Claude out on the Workbench, so opening the account is the first step before any of that work.

One condition comes with the access: use of the Claude API is subject to Anthropic's Commercial Terms of Service. Read those terms as part of getting started, since they govern your organization's access to the API.